Uploading a file to Kiteworks, downloading one, or reading what it contains are tasks an AI assistant can perform with the right plugin. The same plugin lets the assistant create a file from content, rename it, move it elsewhere, or delete it. These actions make up the File Management feature of the Kiteworks MCP Server, a Model Context Protocol (MCP) plugin listed in the Claude marketplace.